A platform may label a date "NAV Date" and place it beside an estimated position value, yet that date belongs to the estimate alone: it is neither a NAV's as-of date nor the row's As-of Date. Likewise the estimate itself, or a purchase amount offered where Commitment is wanted, is shown beneath the table under the platform's own name and date, while the NAV or Commitment column remains "not available". This no-substitution rule comes from alts-brief, a skill in Anthropic's Claude for Financial Advisors plugin.